Details of the agent behind a Managed Agents thread on Amazon Bedrock (beta, Claude API) come back along with the thread in the example response. They cover identity (`id`, `name`, `description`, `version`, and `type` set to `"agent"`) and configuration (`model`, `system`, `tools`, `skills`, `mcp_servers`). The Get Session Thread (Amazon Bedrock) example groups all of these under the top-level `agent` object, where `description` reads `"A focused research subagent."`